The Concentriq LS plugin for Claude, whose marketplace listing says it lets Claude read AI analysis results in Concentriq LS, provides two analysis tools and three further tools named for search status, a user guide URL and user notification settings:

```
get_ias_analysis
list_ias_analyses
get_search_status
get_user_guide_url
get_user_notification_settings
```

The first two are the analysis tools. All five appear in the plugin's tool list on claude.com.